Five Opus models, three Sonnet models, and one Haiku model are listed as able to write up to 300k output tokens on the Message Batches API. The Haiku entry is Claude Haiku 5.5. The Sonnet entries are Claude Sonnet 4.6, Claude Sonnet 5, and Claude Sonnet 5.5. The Opus entries are Claude Opus 4.6, 4.7, 4.8, 5, and 5.5. Each one reaches that limit through a beta header named `output-300k-2026-03-24`.